A PEM private key that signs agent tokens for a self-hosted Claude Managed Agents server can live in a file or in your secret manager. For a file, give its path through `agent_identity.key_file`, also available as `CMA_AGENT_IDENTITY__KEY_FILE`. For a secret, write the secret's name, minus the `secret_store.prefix` value, in `agent_identity.key_secret` or `CMA_AGENT_IDENTITY__KEY_SECRET`. Pick only one of them: the server accepts exactly one signing key location among these two and `kms_key`, the key management service option.